**Once outreach-composer has learned how I write, it reuses that on later runs, right? I'd hate to go through it every time.**

Yes. Step 1 of the outreach-composer skill in Anthropic's Small Business plugin tells Claude to read the shared voice profile, the saved record of how the owner writes, before writing anything. If a profile already exists there, Claude is to use it and skip ahead to Step 2, where each message is grounded in something specific about the prospect. The skill gives two reasons for not starting over: rebuilding the profile every time wastes the owner's patience, and it produces drift. A new profile is built only when none exists.